Amara teaches live coding classes with Claude Code projected on a screen. Now and then a question asking her to rate how things are going appears in the middle of a demonstration, and she would like to see it less often. That question is the session quality survey, and the setting `feedbackSurveyRate` changes how often it appears.

The key is allowed in any settings file, so Amara can set it herself. She could put it in her user file, `~/.claude/settings.json`, or keep it with the course repository in the project file `.claude/settings.json` or the local file `.claude/settings.local.json`. A school that deploys managed settings, the configuration an organization rolls out, can also include `feedbackSurveyRate` there.